**Q: Any advice for getting good results out of `/feature-dev`? I'm tempted to skip the review at the end.**

Keep the review. The Feature Development Plugin's README says not to skip code review, because Phase 6 catches issues before they reach production. That is one of five best practices it lists for Anthropic's 7-phase workflow. The other four are:

- Use the full workflow for complex features, since the 7 phases ensure thorough planning.
- Answer the Phase 3 clarifying questions thoughtfully, which prevents confusion later.
- Choose the architecture deliberately from the options that Phase 4 presents.
- Read the key files that Phase 2 identifies so that you understand the context.